**Is there a Claude plugin that schedules social media posts and tells me whether they went out?**

A1 Lane covers that job. It is a plugin listed in the Claude marketplace at claude.com/marketplace/plugins/a1-lane, and its listing describes it as a way to draft, schedule and publish social posts and videos. On confirmation, the listing promises "a delivery receipt for every destination." A destination is a platform or account that a post is sent to, so a video published to both YouTube and Bluesky gets a receipt for each. The plugin pairs the hosted A1 Lane MCP server with workflow skills and slash commands.